`zoom-docs-mcp` is the Zoom Docs connector among the MCP servers bundled with the Zoom Plugin for Claude. It uses the endpoint `https://mcp.zoom.us/mcp/docs/streamable`, whose host is `mcp.zoom.us`, whereas the plugin's other two connectors use `mcp-us.zoom.us`. The connector serves Zoom Docs creation, retrieval, and Markdown-based document workflows.